During code review, a team lead notices that a colleague's WPF video viewer asks Windows for a fresh bitmap handle on every Zoom frame and never gives any back. He wants the correct way to release them.

The Zoom plugin's Video SDK Windows guide handles this in its recommended WPF conversion. The handle returned by `bitmap.GetHbitmap()` is a GDI handle, so the code frees it with `DeleteObject(hBitmap)` to prevent a GDI handle leak. The call goes in a `finally` block, so it runs after the conversion in the `try` block whether that succeeds or throws. `DeleteObject` comes from `gdi32.dll` and is declared like this:

```csharp
[DllImport("gdi32.dll")]
private static extern bool DeleteObject(IntPtr hObject);
```

The release then reads:

```csharp
finally
{
    DeleteObject(hBitmap);  // Prevent GDI handle leak
}
```